# Questions and answers: models, effort and parallelism in Claude Code

**Can web searches run on a model I choose?**
Yes, in local sessions on Claude Code v2.1.349 or later. The environment variable `CLAUDE_CODE_WEB_SEARCH_MODEL` selects the model that performs WebSearch searches and writes the summary of the results. Give it an alias such as `sonnet` or a full model ID.

**What if searches should use whichever model asked for them?**
Use the value `inherit`:

```bash
export CLAUDE_CODE_WEB_SEARCH_MODEL="inherit"
claude
```

**I named a search model and nothing changed. What should I check?**
Look at the version first, then at the `availableModels` setting. Claude Code disregards a search model that `availableModels` blocks.

**How can a hook command or a Bash tool command learn the effort level?**
It reads `CLAUDE_EFFORT`, which you do not set yourself. Claude Code fills it in for hook commands and Bash tool subprocesses with the effort level setting in force when the subprocess starts: `low`, `medium`, `high`, `xhigh`, or `max`. Hooks get the same value in their `effort.level` field.

**Why is `CLAUDE_EFFORT` empty in my script?**
Claude Code provides it only when the current model supports the effort parameter.

**My workflow made 40 `agent()` calls. Why are they not all running?**
A Claude Code workflow run executes at most 16 agents at the same time by default. The remaining calls are queued, and each one starts when a slot becomes free.

**Why do I see fewer than 16 on a small machine?**
Sixteen is the upper end of the default. Claude Code runs fewer agents at once when it has fewer CPUs available.